**Q: Before I set up the Telegram plugin for Claude Code, I need Bun on my machine, correct?**

Correct. Bun is the prerequisite that the README of the Telegram plugin (`telegram@claude-plugins-official`) lists, because the plugin's MCP server runs on it. That server is the part that logs into Telegram as a bot and forwards your messages to the Claude Code session. Install Bun with this command:

```sh
curl -fsSL https://bun.sh/install | bash
```

The project's site is https://bun.sh. With Bun installed, you can move on to the plugin's setup steps, which begin with creating a bot through @BotFather on Telegram.